Knowing whether a student answered a math question correctly is one thing, and seeing the thinking behind the answer is another. Eedi's listing in the Claude marketplace says that its questions address the second: they go past right and wrong answers in order to reveal student thinking and deepen insights. The listing calls them Diagnostic Questions, and they can be found through the Eedi plugin for Claude.